Every release of `axt-verify` carries at least one log signing key compiled in, taken from the key fingerprints Anthropic publishes for the Access Transparency transparency log (beta). The verifier uses those keys to check checkpoints, which are the signed statements that commit to the log's contents. Because the keys are already in the binary, it never asks the Compliance API which key to trust. A key rotation by Anthropic therefore calls for an upgrade: move to the release holding the new key on the switch date.